**How to Write a Screen Share Renderer Delegate (Zoom Meeting SDK, Windows)**

These steps follow the screen share capture example in the partner-built Zoom plugin in Anthropic's knowledge-work-plugins repository. A renderer delegate is the C++ class whose callbacks receive shared-screen frames and status changes.

1. Include the five required headers.

```cpp
#include <meeting_service_interface.h>
#include <meeting_service_components/meeting_sharing_interface.h>
#include <meeting_service_components/meeting_recording_interface.h>
#include <rawdata/zoom_rawdata_api.h>
#include <rawdata/rawdata_renderer_interface.h>
```

2. Declare a class derived from `ZOOMSDK::IZoomSDKRendererDelegate`. The example names it `ZoomSDKShareRendererDelegate`. Override `onRawDataFrameReceived(YUVRawDataI420* data)`, `onRawDataStatusChanged(RawDataStatus status)` and `onRendererBeDestroyed()`.

3. Handle incoming frames. `onRawDataFrameReceived` is called when a share frame is received. Read its size with `GetStreamWidth()` and `GetStreamHeight()`, and fetch its three image planes as `char*` buffers with `GetYBuffer()`, `GetUBuffer()` and `GetVBuffer()`.

4. Add bookkeeping. The example leaves the callback at once when the pointer is null, increments a frame counter, notices a new resolution by comparing the current size with the last one seen, and prints a log line on every 30th frame.

```cpp
if (!data) return;
m_frameCount++;
unsigned int width = data->GetStreamWidth();
unsigned int height = data->GetStreamHeight();
if (width != m_lastWidth || height != m_lastHeight) {
    m_lastWidth = width;
    m_lastHeight = height;
}
if (m_frameCount % 30 == 0) {
    std::cout << "[Share] Frame " << m_frameCount
              << " - " << width << "x" << height
              << std::endl;
}
```

5. React to status. `onRawDataStatusChanged` runs when the renderer's status changes. Its `RawDataStatus` argument takes values such as `RawData_On` and `RawData_Off`; the example switches on these two and prints any other value in a default case.